A new hire on a chemistry-homework helper writes in the team wiki that, since the company attached its own key on Claude Platform, nothing can ever be kept outside that key. A reviewer asks whether that is accurate.

It needs correcting. Even with customer-managed encryption keys (CMEK), Anthropic may preserve specific records under Anthropic-managed encryption, outside the customer's key, in three narrow cases:

- Anthropic is required by law to retain records, for example material reported to NCMEC under 18 U.S.C. § 2258A.
- There is an exigent risk of serious harm, for example CBRNE weapons development, offensive cyberattacks, or imminent threats of violence.
- Section D.4 of Anthropic's Commercial Terms of Service is violated, or equivalent terms in the customer's other applicable agreement with Anthropic.

The wiki entry should list these three exceptions beside its description of the key.